Over one weekend, a new microbiology researcher settles on a topic that will probably occupy him for four years. His advisor asks why he decided so fast, and he says that he wanted to get to the bench.

His habit has a name in the scientific-problem-selection skill, which ships in the Bio-Research plugin of Anthropic's knowledge-work-plugins GitHub repository. The skill calls it the "Time Paradox": scientists typically spend days choosing a problem and years solving it. According to the skill, this imbalance limits impact, and its stated aim is to help scientists invest more time in choosing wisely. It does so through nine component skills with their own time estimates. Idea generation alone is given about 1 week, and the complete workflow is given 1-6 weeks.